**Q: Honestly, when a counterparty's clause is bad I like to drop in our own language. Why does the dpa-review skill push Claude toward tiny edits instead?**

Because it regards a redline as a negotiation artifact, not a rewrite. The dpa-review skill in the privacy-legal plugin of Anthropic's claude-for-legal repository tells Claude to edit a Data Processing Agreement at the smallest possible granularity. Its reasoning is that replacing a whole clause comes across as aggressive, makes the counterparty re-read the entire clause, and throws away the parts of their drafting that were fine. Surgical redlines, such as striking a word or inserting a phrase, signal that you have specific asks, and the skill says they are faster to read, understand and accept.